Two people creating Claude Console organizations from different places may see different sign-up forms, one with a space for a tax number and one without. The address each of them entered explains the difference. Only an address that is eligible for tax purposes brings up the tax or VAT ID field, and because eligibility depends on the address, the field cannot show up until the address information has been filled in.